The `onUserVideoStatusChanged` handler in the Zoom plugin's Windows Canvas API example, from Anthropic's `knowledge-work-plugins` repository, walks through the user list that the Zoom Video SDK passes to it. That list is an `IVideoSDKVector<IZoomVideoSDKUser*>`, read with `GetCount()` and `GetItem(i)`. Before the loop, the handler gets the local user from `g_sdk->getSessionInfo()->getMyself()`. It then skips that user, because self video is handled separately.

```cpp
IZoomVideoSDKUser* myself = g_sdk->getSessionInfo()->getMyself();

for (int i = 0; i < userList->GetCount(); i++) {
    IZoomVideoSDKUser* user = userList->GetItem(i);

    // Skip self (handled separately)
    if (user == myself) continue;
```